Asking Claude Opus 4.6 a question through Amazon Bedrock in Java takes a client, a set of parameters and one create call. With version 2.x of the Anthropic Java SDK, the parameters name the model as `global.anthropic.claude-opus-4-6-v1`, and the result is a `Message`. What routes the client to Bedrock is the class passed to `.backend(...)`, namely `BedrockBackend` from `com.anthropic.bedrock.backends`.

```java
import com.anthropic.bedrock.backends.BedrockBackend;
import com.anthropic.client.AnthropicClient;
import com.anthropic.client.okhttp.AnthropicOkHttpClient;
import com.anthropic.models.messages.Message;
import com.anthropic.models.messages.MessageCreateParams;

void main() {
    AnthropicClient client = AnthropicOkHttpClient.builder()
        .backend(BedrockBackend.fromEnv())
        .build();

    MessageCreateParams params = MessageCreateParams.builder()
        .model("global.anthropic.claude-opus-4-6-v1")
        .maxTokens(1024L)
        .addUserMessage("Name the largest planet in the solar system.")
        .build();

    Message response = client.messages().create(params);
}
```